A potter has photographed a new line of glazed mugs and wants those photos, not stock art, in next week's Instagram graphics. The graphics come from a Canva template whose blanks are filled by autofill, an API call that puts values into a template's fields.

The gotchas file of the social-content-engine skill, part of Anthropic's small-business plugin in the anthropics/knowledge-work-plugins GitHub repository, lays out how the photo gets there:

1. Upload the photo via `POST /v1/asset-uploads`.
2. Poll `GET /v1/asset-uploads/{job_id}` until `status == "success"`.
3. Extract `asset.id` from the response.
4. Pass that exact ID into the autofill image field.

The order matters because, according to the skill, Canva does not error on an empty string, file path, URL or stale ID in an image field. It silently renders a default placeholder graphic where the mug should be.